**Q: Why can I email-invite people to some of my Claude artifacts but not this one?**

Two kinds of artifacts can't be shared by email invitation, the beta feature on Pro, Max, Ultra, Team and Enterprise plans. The first is an artifact that connects to other websites. The second is an artifact containing an uploaded file that is still being checked or that didn't pass the check. Open the artifact's "Share" menu to confirm, because it tells you when one of these restrictions applies. If you recently uploaded a file to this artifact, the check on that file may be the reason.